**Turning auto mode off while sessions are open**

Gareth manages Claude Code for an engineering department and has decided to switch auto mode off for everyone. Many engineers leave sessions open for days, and he had planned to message them all asking for a restart.

An improvement to managed settings in Claude Code 2.1.341 (December 9, 2026) covered this. Turning auto mode off for an organization now also applied to sessions that were already running.

The timing matters: a running session picks up the change soon after it next enters auto mode, not at the moment Gareth saves the setting. To see whether an engineer has 2.1.341 or later, he can ask them to run `claude --version`.